# Runbook: Bringing Up SPIRE from Nothing for Claude API Access

Follow this order when no SPIRE deployment exists yet and workloads will reach the Claude API through Workload Identity Federation (WIF). SPIRE is the open-source reference implementation of SPIFFE, and the tokens it issues for this purpose are JWT-SVIDs.

**Step 0: Confirm access.** The person doing the Anthropic work needs permission in the Claude Console, for the Anthropic organization, to create service accounts, federation issuers and federation rules.

**Step 1: Deploy SPIRE Server and SPIRE Agent.** WIF presumes a deployment that issues workload identities and makes JWT-SVIDs available to workloads.

**Step 2: Pick how Anthropic gets the signing keys.**

- `discovery` mode: Anthropic reads an OIDC discovery document from a publicly reachable HTTPS URL, which must satisfy Anthropic's URL field constraints.
- `inline` mode: you export the JSON Web Key Set (JWKS) and register it with Anthropic directly.

**Step 3: For `discovery` mode, add the SPIRE OIDC Discovery Provider.** Step 1 did not install it, because a default SPIRE install leaves it out. Run it as its own service next to SPIRE Server. It serves `/.well-known/openid-configuration` and a JWKS endpoint for the trust domain's JWT signing keys, which lets JWT-SVIDs be validated as ordinary OIDC tokens. Check that it answers from the public internet, since `discovery` mode depends on that.

**Step 4: With the provider running, finish three SPIRE-side items.**

1. Set `jwt_issuer` on SPIRE Server to match the discovery URL.
2. Create a registration entry for the workload that calls the Claude API.
3. Give that workload a way to fetch a JWT-SVID with the Anthropic audience, `https://api.anthropic.com`.

The remaining work happens on the Anthropic side.